A `document` block is how a Claude Messages API request includes a PDF or text file uploaded through the Files API. Its fields sit at two levels. Inside `source` are `type: "file"` and the `file_id`; on the block itself, next to `source`, are `title` and `citations`. In TypeScript, where `uploaded` is the result of `client.files.upload`:

```typescript
{
  type: "document",
  source: { type: "file", file_id: uploaded.id },
  title: "Q4 Report",
  citations: { enabled: true },
}
```